Thinking, when active on a Claude API request, brings a system prompt with it. The API adds this prompt itself, and its purpose is to support thinking, the feature in which Claude reasons through a problem before answering. The condition is simply that thinking is active: while it is, the API includes the supporting system prompt in the request.